The advisor model's policy decides whether your client can read advice in Claude Managed Agents (beta), mirroring the result variants of the Messages API advisor tool. An advisor, the model that the primary thread consults, delivers readable text if it returns plaintext results, as Claude Opus 4.8 does. A redacted-result advisor such as `claude-opus-5-6` delivers a `[{"type": "redacted"}]` placeholder on every client surface, while the agent reads the full advice server-side. Some agent models pair only with redacted-result advisors. Advisors are not available on Amazon Bedrock.